Before an AI agent can control an Android device through this Claude marketplace plugin, a few things must be in place. Python has to be version 3.13 or higher, the UV package manager has to be available, and Android Debug Bridge (ADB) has to be installed with the device both connected and authorized. Together these make up the minimum requirements listed for Android-MCP, a lightweight MCP server for the Android operating system.